**Design note: security controls for a Claude bash tool integration**

With the Claude API's bash tool (`bash_20250124`), Claude chooses the command and your application runs it. Whatever Claude requests reaches your shell, so the design starts from treating each command as untrusted input.

**Isolation comes first.** Run the bash session in an isolated environment, such as a container or a virtual machine. Inside it, use the least-privileged user that can still do the work.

Four further controls sit on top of isolation, each acting at a different moment:

1. **Before a command runs: validation.** Check it against an allowlist, an explicit set of permitted commands. A blocklist is the weaker choice because it misses any command its author didn't anticipate. A simple allowlist check catches obvious mistakes and does not replace isolation.
2. **While it runs: resource limits.** Cap CPU, memory, and disk for the shell process. `ulimit` is one way to do this.
3. **Around the run: logging.** Record every command and its output so that what ran can be audited. In Python, logging configured with `logging.basicConfig` writes to `stderr` by default, so direct the records to a file or your logging pipeline if they are to be kept. Add whatever links a record to its request, such as the end user and the `tool_use_id`, the identifier of the tool call being answered.
4. **Before the output goes back: redaction.** Remove credentials and other secrets from the output, and only then place it in the `tool_result` block that returns to Claude.

All of these are the application's responsibility, because the bash tool is a client tool and the shell process runs in your environment.